**Q: I'm writing a backend for the shopping agent in anthropics/commerce-agents. If a product exists in our catalog but has sold out, that's `Unavailable` and not `NotOffered`, correct?**

Correct. The `backend.py` module of the `shopping_agent` package separates the two cases. `Unavailable` means that the item is in the catalog but out of stock, which matches a sold-out product. `NotOffered` means that one item or seller is not served.

Both names sit in the same module as `StorefrontBackend`, the piece that a deployment implements to run the shopping agent on its store. The package is in the `shopping-agent/core` directory of Anthropic's repository and is shared by the Messages API, Claude Agent SDK and Managed Agents paths.